Claude's model menu, next to the send button, holds two adjustable settings: model and effort. The model sets the level of capability, and a user can switch up to a larger one like Opus or Fable or down to a less capable one like Sonnet. Effort signals how hard that model should work. Both settings help when results miss the mark, as with missed instructions, unfinished work or low quality. They also help when Claude delivers more than needed, such as longer waits, longer answers or extra work nobody requested.